**Q: What quality check do the math items go through before a teacher gets them from the k12-check-for-understanding skill?**

Every item passes through two gates in Step 6 (Verify) of Anthropic's `k12-check-for-understanding` skill. Claude is told to read `references/verification.md` in full, then read both files back from `$OUTPUT_DIR`, or the deck and the guide when the check was made as slides. The first gate asks whether more than one choice can be defended. The second asks whether each distractor, meaning each wrong choice, is one that a real student's reasoning reaches. Claude fixes what the gates find and rewrites the files. The skill calls delivering a check that hasn't been through both gates "a critical failure."